**Q: I'd love a morning summary in Slack from a Claude agent, but I really don't want to babysit a server. How much setup does the `daily-brief/` quickstart take?**

There is no host process to run. The `daily-brief/` project, a Claude Managed Agents quickstart in Anthropic's claude-quickstarts repository, posts one short brief to Slack every weekday morning, drawn from your Slack channels and GitHub pull requests.

It uses six resources: an agent, an environment, two memory stores, a vault, and a cron deployment. All six are defined as files and applied with `ant apply`. Setup therefore comes down to one script plus two vault credentials.